A solo founder running a subscription box site has connected his session-recording data to his coding assistant but sits staring at the prompt, unsure whether he needs to learn a special query syntax.

The LogRocket plugin for Claude Code is used by asking Claude naturally about LogRocket data. Its listing suggests prompts he can copy or adapt:

- "Find sessions where users hit errors on the checkout page in the last 24 hours"
- "What are the top issues affecting users this week?"
- "Show me sessions with rage clicks on the signup form"

The first fits his worry about lost orders, the second gives him a weekly overview of problems, and the third points him to sessions with rage clicks on the form where visitors sign up.